**If my tests pass, have I proven that the receiver requires the agent token?**

*I've assumed that a passing gateway check plus a working session means nobody can reach our MCP server with just the vault credential. Correct?*

No, that conclusion goes beyond what those tests show. On self-hosted Claude Managed Agents, an MCP entry with `agent_token_header` sends two things: the vault credential and an agent token, a short-lived JWT naming the agent. The `cma-server check-gateway` command sends tokens but no vault credential. Neither that command nor a test session demonstrates that the receiver turns away a vault credential that arrives without a token. Ask whoever owns the MCP server or gateway to confirm that it rejects such a request.